Explicit direction is something Claude 4 and later models need from a prompt. These models, which include Claude Haiku 5.5, also communicate in a more concise, direct style. Claude Haiku 3.5 and Claude Haiku 3 came before that generation, so migrating Claude API code from either one to Claude Haiku 5.5 includes reviewing the existing prompts. Anthropic's guides "Prompting Claude Haiku 5.5" and "Prompting best practices" are the references to review them against.